A developer adapting an advisory firm's meeting-prep workflows wants to know where the instructions for pulling client data from Schwab live, and how much they decide. In Anthropic's Claude for Financial Advisors plugin (GitHub repository anthropics/claude-for-financial-advisors), the file is `providers/schwab/read-accounts.md`. It gives rules for a read of Schwab, a custodian. A read pulls a household's accounts, balances, positions, tax lots, gains, transactions, money movement or alerts.

The file is narrow. It says only what is particular to Schwab's answers. Everything else follows the read's own instructions, and that includes which fields the read fills and which status it returns. To learn how Schwab dates, keys or amounts are handled, the developer opens this file. To learn what the output fields are, the developer looks at the instructions of the read itself.